The `stakeholder-summary` skill in the commercial-legal plugin of Anthropic's claude-for-legal repository has a variant for contract reviews that found 🔴 or 🟠 issues. The summary stays at two paragraphs and is marked NEEDS CHANGES. The first paragraph still says what the agreement is, while the second becomes "here's what we're pushing back on and why." It states how many things are going back to the counterparty, names the main issue in plain English, and gives a realistic assessment such as "They'll probably agree" or "This might be a sticking point — will keep you posted."